For an hour, the maintainer of a genealogy research chat has compared Claude's most recent reply with the copy in her request. They match. The Claude API still returns a 400 error saying that `thinking` or `redacted_thinking` blocks "in the latest assistant message cannot be modified."

The word "latest" sent her to the wrong place. The altered thinking block, a block that holds Claude's reasoning, can sit in any assistant turn of the conversation. In her app, a nightly job had rewritten a reply from ten turns earlier.

When this error appears, check the whole history for a thinking block that was edited, reordered, or dropped from a run of blocks. Then resend every assistant turn, old and new, exactly as the API returned it, including its `redacted_thinking` blocks.